Two Claude Code sessions can both run on cloud infrastructure, away from the user's machine, and yet only one may be retrievable through Anthropic's Compliance API. The retrievable one belongs to a project in the new projects experience, and the remote session endpoints return it. The other falls under the general exclusion. Sessions of this kind are called Claude Code cloud sessions.